*New on this team, and our Claude Tag sync log says `runner_pool_restricted`. I assumed only the environment failed and the rest went through. Right?*

The rest did not go through. When the Claude Tag API (beta, Claude Enterprise organizations only) rejects one setting for a Slack channel or workspace, it stores none of them.

`runner_pool_restricted` is the refusal for an environment that involves a restricted runner pool. That is a pool which only some members may use and which an organization owner chooses in claude.ai. A version-control sync handles it in two parts: resend the other settings without the environment, then report the environment difference to an organization owner. Nulling the environment isn't a workaround, because clearing a stored restricted runner pool returns `400`.